Three contractors have worked on a Ruby genealogy assistant, and the new maintainer wants a style rule for writing chat turns before adopting Ruby SDK v2, which uses API version `2026-10-21`. He asks which forms are valid.

Three forms work in v2:

```ruby
{role: :user, content: "Hello, Claude"}
Anthropic::MessageParam.new(role: :user, content: "Hello, Claude")
Anthropic::UserMessageParam.new(content: "Hello, Claude")
```

A plain hash is unchanged. The second form still runs, although `Anthropic::MessageParam` is now a union with one class per role: the call returns an instance of the class for the given role, here `Anthropic::UserMessageParam`. It takes keywords only. The third form names the role's class directly and passes no `role:`. `Anthropic::AssistantMessageParam` and `Anthropic::SystemMessageParam` are the classes for the other two roles.